Async tools on the Claude Messages API allow Claude to end its turn while a call is still running. After a `tool_result` with `status: "running"`, Claude may have something to tell the user, so it says it and calls no tool. Such a response is normal, and the work isn't over. The application delivers the tool's result in a new `user` message once the tool finishes.